Suppose an engineer asks Claude in Slack to relate a ticket to a deploy and to the error rate. That information lives in three systems, and Claude needs a connection to every one of them to join the pieces into a single answer. This is the reason that read-only connectors in Claude Tag deliver the most value when an admin adds several together.